A recipe-digitizing app was written some time ago in Python, and its upload code still attaches the header value `files-api-2025-04-14` to requests. The maintainer wonders whether new features need that value too.

They don't. The Claude Files API, which stores uploaded files for use in Messages API requests, is out of beta. The current way to call it in Python is `client.files`, with no beta header. The one condition is the library version: this needs Anthropic Python SDK 0.124.0 or later, so the maintainer should check the installed version first and upgrade if it is older.

```python
import anthropic
from pathlib import Path

client = anthropic.Anthropic()
uploaded = client.files.upload(file=Path("cookbook.pdf"))
```

New code can follow this form directly, and the older code that sends `files-api-2025-04-14` can be moved off that header.